**Briefing: the tools available to the math-proof solo skill**

*What it is.* Solo is a Claude Code skill in the math-proof plugin, which Anthropic publishes in its anthropics/claude-plugins-official repository on GitHub. Under it, Claude solves a single hard mathematics problem on its own in the current session. There are no sub-agents and no rounds; Claude reasons in stages, logs each settled step in a notes file and finishes with a proof.md that stands on its own.

*What the frontmatter sets.* Frontmatter is the block of settings at the top of the skill's SKILL.md file. For solo, it includes these lines:

```
disable-model-invocation: true
disallowed-tools: WebSearch, WebFetch, AskUserQuestion
allowed-tools: Read, Write, Edit, Glob, Grep, Bash(mkdir *), Bash(cp *), Bash(cmp *)
```

Three tools are switched off: WebSearch, WebFetch and AskUserQuestion. The allowed list holds five file tools (Read, Write, Edit, Glob and Grep) and three shell command patterns.

*How the instructions match those settings.* The body of the skill tells Claude that it has "no web access and no code execution; this is a pure reasoning task." The shell has three jobs only: `mkdir` creates the run directory, `cp` copies a problem file into it, and `cmp` checks whether a problem file matches the one already stored there. Even the check for whether a problem file exists is to be made with Read or Glob, not the shell. The skill also directs Claude to work unattended and never pause to ask anything, since there is no one available to answer questions, which lines up with AskUserQuestion being disallowed.